**Q: I had no way to be in San Francisco on May 7, 2026. What did Anthropic offer people who wanted to watch Code with Claude: Extended remotely?**

There was no option to watch live. Anthropic said Code with Claude: Extended San Francisco would not be livestreamed. It did say the sessions would be recorded and made publicly available after the event. For anyone not in the room, the announced way to see the sessions was therefore the recordings released afterward, not a broadcast on the day.